Before switching a skill off, Claude has to establish where that skill came from. Two records are consulted, the install log and the installed table in CLAUDE.md, which is also how uninstall makes its check. A community skill that was installed through the hub may be disabled, whereas a first-party plugin's skill is off-limits and is never to be disabled. These are the first two safety rules of `disable`, a skill in legal-builder-hub, which is a plugin in Anthropic's claude-for-legal repository on GitHub.